Every model that Yusuf tried has failed the same spreadsheet-formula task in his finance team's test suite. He is about to label it the hardest item in the set and show it off in a presentation.

The audit guide of Anthropic's eval-audit-and-sweep skill, from the anthropics/cwc-workshops repository, suggests a different reading: a 0% pass rate across all models is more often a broken task than a genuinely hard one. A task with no known passing answer may be unsolvable as posed. The guide's check is whether each task ships with at least one worked solution or gold answer, meaning a reference answer, that actually passes the grader, the part of the eval that decides pass or fail. The way to spot-check is to run the reference solution through the grader. Yusuf can do that with his own formula before presenting anything.